A two-person startup is trimming its process. Kwame proposes dropping the pull request security review and the CI scan, reasoning that the add-on in their Claude Code sessions will refuse to let vulnerable code be saved or committed.

That add-on, the security-guidance plugin, does not work as a gate. It checks Claude's work on each file edit, at the end of each turn, and on each commit or push that Claude makes, and none of these layers block writes or commits. Findings reach the Claude instance writing the code as instructions, and Claude addresses them in the conversation. The review model can also miss issues.

Kwame should treat the plugin as one layer of defense in depth, not a complete security solution, and keep the later checks. The plugin reduces what reaches a pull request, and Code Review, which runs on pull requests, catches what does.